**Sorry if this is basic. Listing our organization webhooks works, but fetching a single one by ID says 404. What did I do?**

Most likely the ID is the problem. With organization webhooks (beta, Claude API), a request such as `GET /v1/organizations/webhooks/{webhook_endpoint_id}` returns a `404` when `webhook_endpoint_id` doesn't match an endpoint in your organization. The same applies to update, delete, and replace-secret requests, which carry the ID in their paths too.

Print the IDs that your organization has, using the Python SDK, and compare them with the one you sent:

```python
client = anthropic.Anthropic()

endpoints = client.beta.organization.webhooks.list()

for endpoint in endpoints:
    print(f"{endpoint.id}: {endpoint.url} ({endpoint.state})")
```

If the ID appears there, confirm that the failing request also sends `anthropic-beta: webhooks-2026-10-07`, because omitting that header gives a `404` as well.